Whether an infringement triage can cite case law, prior rulings or prior art depends partly on which integrations are available to the practice, namely CourtListener and Solve Intelligence. For that reason Claude looks them up in the practice profile when running the ip-legal plugin's `infringement-triage` skill, found in Anthropic's claude-for-legal repository. A separate rule covers subjective legal thresholds, on which the same skill declares that it never reaches a conclusion.